**I've been assuming the Lovable connector for Claude can only look at projects I already have, and that starting or shipping one means going elsewhere. Is that right?**

That assumption is mistaken. The Lovable MCP Server, which is the Lovable connector in the Claude marketplace, includes `create_project` and `deploy_project`, so both creation and deployment are part of its tool set. Its project tools also include `list_projects` and `get_project`, along with `remix_project`. Two more listing tools round out the group: `list_template_projects` and `list_library_projects`. Lovable's own description of the server says it lets you create, iterate on, inspect, and deploy Lovable projects.